Because new state laws arrive with each legislative session, and because regulators' interpretive guidance changes what "compliance" means for a given control, a privacy gap analysis has to confirm that its rules are current. That is the reasoning of reg-gap-analysis, a skill in the privacy-legal plugin of Anthropic's claude-for-legal repository. It directs Claude to look up the requirements now in force for each relevant category ahead of drafting, to cite primary sources, and to mark anything unconfirmed for an attorney to verify rather than state it as a rule.